**We'd like to keep the number of secrets down. Could our existing Compliance Access Key double as the credential for reading plugins, and is there a catch?**

Yes, if it has `read:compliance_org_data`. That is the Compliance API's scope for organization metadata (names, types, roles and groups) and effective settings, and it also grants every `GET` endpoint of the Claude Enterprise Plugins API, so no second key is needed.

The catch is a dependency: the grant holds only while the Compliance API is on. With it off, a `GET` returns `400` unless the key also carries `read:plugins` or `read:org_audit`. A key that has no organization of its own gets `404` in that situation instead. The scope allows neither writes nor marketplace validation.